To attach a terminal to a particular Claude Managed Agents session, first find its ID, a value such as `sesn_011CZkZAtmR3yMPDzynEDxu7`. If the create response is no longer at hand, look the session up in the Claude Console or run `ant beta:sessions list`. The session must belong to your workspace. Then hand the ID to the connect command of the ant CLI (1.32.0 or later):

```bash
ant beta:sessions connect sesn_011CZkZAtmR3yMPDzynEDxu7
```